**Upgrading Claude models is a one-line change, right? I was going to ship `claude-opus-5-6` on Friday.**

Don't count on one line. A Messages API request that your current model accepts can come back as a 400 error from Claude Opus 5.6 when the model ID is the only thing you changed.

What breaks depends on where you start. From Claude Opus 5, you can't disable thinking or force a tool call. From Claude Opus 4.6, thinking budgets and sampling parameters are rejected. From Claude Sonnet 5.5, the `between_tools` thinking type is rejected. Even from Claude Opus 5.5, whose thinking and tool choice settings carry over, you need to check the data retention requirement and whether your code edits earlier turns. Go through the checklist for your starting model before Friday.